**What `display: "titles"` streams**

`display: "titles"` is the Claude API setting for thinking titles. With it, Claude Sonnet 5.6 can stream short titles that describe what it is currently working on, which gives an interface something to present as progress. The titles replace the thinking summary, so a request gets them in place of the summary. Thinking titles are a beta feature on Claude 4 and later models.